**Q: Our team has both bankers and research analysts. What would each group get from the Claude for Financial Services plugins?**

Anthropic's anthropics/financial-services repository has a vertical plugin, meaning a bundle of skills and slash commands, for each group.

For the bankers, the investment-banking plugin adds CIMs (Confidential Information Memorandums), teasers, process letters, buyer lists, merger models and deal tracking. For the analysts, the equity-research plugin adds earnings notes, initiations, model updates, and thesis and catalyst tracking.

Install the core financial-analysis plugin first, since it holds the shared modeling skills and data connectors, and then add both in Claude Code:

```bash
claude plugin install investment-banking@claude-for-financial-services
claude plugin install equity-research@claude-for-financial-services
```

The outputs are draft work product for review by a qualified professional, not investment advice.